`commonroom_get_message_drafts` returns each contact's draft, for up to 10 contacts per call, when a sequence uses RoomieAI prompts. The Common Room plugin's compose-outreach skill has Claude compare each draft with the outreach hook and propose edits that work the hook in while keeping the admin's prompt and voice. Claude shows the final snippets and explains that they fill RoomieAI slots in the sequence's own template, not the whole email, and that edits stay on the contact for later enrollments too. Without RoomieAI prompts, the sequence's existing content is sent, not the drafted email.